Before pointing new search code at thousands of meeting minutes, a town council's web developer wants a tiny trial whose correct answer is known in advance.

The Voyage AI quickstart in Claude Platform's embeddings guide provides one. Embeddings are vectors that make texts comparable by meaning. The example uses Python and the `voyage-4` model to embed six short documents on unrelated topics: the Mediterranean diet, photosynthesis, 20th-century electronics, rivers, an Apple conference call and Shakespeare. It then embeds the query "When is Apple's conference call scheduled?" and picks the document with the highest dot product. The fifth document wins:

```text
Apple's conference call to discuss fourth fiscal quarter results and business updates is scheduled for Thursday, November 2, 2023 at 2:00 p.m. PT / 5:00 p.m. ET.
```

The six documents are embedded with `input_type="document"` and the question with `input_type="query"`. The developer can reproduce that result and then swap in the minutes.